**Our Claude for Government organization got more seats yesterday. Some of our Unassigned people picked up a seat on their own, but a handful are still Unassigned. Why only some?**

Adding seats in Claude for Government automatically seats only those **Unassigned** users (people with no seat and no model access) who belong to a directory group that is mapped to a seat tier. The ones who picked up seats were in a mapped group. Everyone else stays Unassigned until someone picks a tier for them. An organization owner can choose a tier for each of those users, and a tenant administrator can also do it from your organization's admin view. The tier's **Limit** still applies, so you can't assign more users to a tier than its allocated seats allow.